Acting on one piece of Claude's answer while ignoring the other is possible when a ticket classification prompt puts the summary in `<summary>` tags and the label in `<intent>` tags. An application might read just the intent to choose the ticket's recipient. Regular expressions perform the extraction, as in this Python snippet, where `summary_and_intent` is the text that Claude returned:

```python
import re

intent_match = re.search(r"<intent>(.*?)</intent>", summary_and_intent, re.DOTALL)
intent = intent_match.group(1).strip() if intent_match else ""
```